Before loading spending data into a warehouse table, a data engineer named Lars needs to decide on the columns. His company runs a Claude Enterprise organization, and he wants one record per person and period.

List Effective Spend Limits (`GET /v1/organizations/spend_limits/effective`) fits, since this beta Claude API endpoint returns one row per (member, period) for which the member resolves a limit. It does not support Claude Console organizations. Each row in the `data` array has nine fields:

- `actor`: a user or a scoped Admin API key.
- `amount`: the effective limit, or `null` when no limit applies for that period.
- `auto_raise`: details of an automatic raise, or `null`.
- `currency`: the ISO 4217 billing currency code.
- `period`: `"daily"`, `"weekly"` or `"monthly"`.
- `period_to_date_spend`: spend so far in the current period.
- `scope` and `source`: scope objects, with `source` showing where the limit was inherited from.
- `spend_limit_id`: a string identifying the limit.